**Server-closed calls: three triggers and one consequence**

A server-closed call is a tool call that Claude Managed Agents ends before your client answers, in a session with async tools. The server closes a script's open calls when it ends the script, for example at a `user.interrupt` (which ends all scripts on the threads it reaches) or when the agent ends the script. It also closes a waiting call if you remove its tool from the primary thread's agent, and then the script continues. The server writes an error result and ignores a later answer. For a custom tool, that result is a `user.custom_tool_result` you did not send.